**Shipping the ext-apps library inside the widget HTML**

Scripts cannot be fetched from a CDN inside an MCP app's widget iframe, because its content security policy blocks them, so the library has to travel within the HTML itself. On the server, `require.resolve("@modelcontextprotocol/ext-apps/app-with-deps")` locates the browser bundle and `readFileSync` loads it. Its final `export{...}` statement is then rewritten as a `globalThis.ExtApps={...}` object. The last step puts that text, held in `bundle`, into the page:

```typescript
const pickerHtml = readFileSync("./widgets/picker.html", "utf8")
  .replace("/*__EXT_APPS_BUNDLE__*/", () => bundle);
```

This procedure comes from the picker scaffold in the `build-mcp-app` skill of the `mcp-server-dev` plugin, which labels bundling mandatory.